**Nested folders broke detection: `environments/staging/cloud.yaml` gets skipped.** *Isn't being somewhere under `environments/` enough?*

It isn't. While walking a directory, `ant apply` (the `ant` CLI command that creates Claude API resources from files) takes a file's kind from the first rule that matches:

1. A top-level `type` field.
2. The directory the file is directly in: `agents/`, `environments/`, `memory_stores/`, `deployments/`, or `vaults/`.
3. A file name starting with the kind, like `environment_staging.md`.

Your file is directly in `staging/`, so move it, rename it, or add `type`.

Renaming doesn't work for vaults. Other tools name their secrets files `vault.yml`, so `vault_staging.yaml` sets no kind. Keep a vault file in `vaults/` or give it `type: vault`. Vault files need CLI version 1.34.0 or later.